Whether a generated plot or a computer-use screenshot appears inside an eval's `report.html` depends on which claude-api skill builder made the page. With `build-report-lite.mjs`, the reader gets a link to the trace file and opens each path named by an attachment's `ref` by hand. Seeing the artifact in the report, be it an input PDF or image, generated HTML or SVG, or a file the model wrote, takes the prebuilt rendering of the full viewer, `build-report.mjs`.